The statistics library that a doctoral student in ecology depends on fixed a bug two days ago. Each time he asks Claude to update it, he ends up with the previous version, and he is about to patch the bug by hand in his own script.

He doesn't have to. In Claude Science (beta), some Python installs skip PyPI releases younger than seven days, in case a release was hijacked. A person who needs such a release can ask Claude to install that exact version without waiting. He names the package and the version number, and says that Claude shouldn't wait.

The condition is trust. Because the seven-day delay exists to guard against hijacked releases, he should ask for the early install only if he trusts this particular release.